**I'm drawing our architecture diagram. Which way do the arrows go for Managed Agents webhooks: both ways, so that we can also launch sessions through them?**

Draw a single arrow, from Anthropic to your server. Managed Agents webhooks are outbound notifications: Anthropic POSTs to your HTTPS endpoint to report on session and vault state, with event types such as `session.status_idled` and `vault_credential.refresh_failed`. Nothing about the feature triggers a session.

Launching sessions belongs on a separate arrow that starts in your own application, which calls `sessions.create()`. If an outside service is supposed to cause that launch, its webhook goes to your server first, as ordinary application code with no Anthropic-specific wire format.